**The Tier dropdown: moving members between Chat and Chat + Claude Code**

The **Tier** dropdown reassigns a member between seat types on legacy Claude Enterprise plans, within the existing allocation of seats.

1. Go to Organization settings > Members.
2. Find the member to reassign.
3. Click the dropdown under **Tier**.
4. Select "Chat" or "Chat + Claude Code."

A move from Chat + Claude Code to Chat removes the member's Claude Code access, and a move in the opposite direction grants it.